Priya has just left a corporate legal department to open a two-person litigation practice, and within a month she has five clients. She uses Claude for legal work and wants some way to open a separate space for each engagement, move between them, and put finished ones away.

The Litigation Counsel plugin (`litigation-legal`) in Anthropic's GitHub repository anthropics/claude-for-legal includes a skill for this, called `matter-workspace`. It manages matter workspaces for multi-client practices. A matter workspace holds the context of one client or engagement, and the active matter is the one currently selected. The skill covers five jobs: creating a workspace, listing matters, switching the active matter, closing a matter by archiving it, and detaching so that work happens at practice level with no active matter. Priya reaches all five through `/litigation-legal:matter-workspace`.